# Worked example: handling one click from Claude's browser use tool

An application declares the browser use tool (`browser_toolset_20260801`) in a Messages API request, and Claude returns this call to the `left_click` member tool:

```json
{
  "type": "tool_use",
  "id": "toolu_01D7FLrfh4GYq7yT1ULFeyMV",
  "name": "left_click",
  "toolset_name": "browser",
  "input": { "target": { "type": "coordinate", "x": 640, "y": 310 } }
}
```

**Step 1: choose the tab.** The `input` consists of exactly the parameters defined for the member, which for `left_click` are `target`, an optional `modifiers`, and an optional `tab_id`. No `tab_id` is present, so the click goes to the active tab.

**Step 2: validate.** Claude is told each member's input bounds and output conventions, yet the API enforces neither. The executor (the application code driving the browser) confirms that 640 and 310 fall inside its viewport before it clicks.

**Step 3: pick the result format.** `left_click` returns a `text` block, here a short acknowledgment that the click happened. An `image` block is mandatory only for `screenshot` and `zoom`. A tab-management call (`new_tab`, `list_tabs`, `switch_tab`, or `close_tab`) would instead be answered with exactly one `browser_state` block, the block that reports tab information.

**Step 4: attach the outcome.** Because a click isn't tab management, its result may also carry an `image` block. The executor captures the page after the click and adds that screenshot, so Claude sees what changed without issuing another `screenshot` call.

**Step 5: check the final content.** The `tool_result` now holds one `text` block and one `image` block. Both are permitted, since member results are limited to `text`, `image`, and `browser_state` blocks.